Macro & Rates Dashboard is one of two FX & Macro workflows in the LSEG plugin for Claude, the other being FX Carry Trade. It monitors four things: economic indicators, yield curve shapes, real rate decomposition and financial conditions. The plugin's marketplace listing says that this monitoring is available "for any major economy."